Callum, a consultant, is advising a bank's tooling team on routing AI tool access through the company login. The lead engineer is skeptical of designs that exist only on paper and asks whether anyone had built the whole thing.

SEP-990, the Model Context Protocol (MCP) proposal created on 2025-06-04 and titled "Enable enterprise IdP policy controls during MCP OAuth flows", reported on its testing. IdP means identity provider, the organization's login system. The proposal cited an end-to-end implementation at https://github.com/oktadev/okta-cross-app-access-mcp. It also mentioned MCP implementations with some partners, which were in progress at that time.

Callum can point the engineer to that repository as the implementation the proposal named. He should add that SEP-990 is Final and kept as a historical record that does not reflect later protocol changes, so the team's requirements should come from the current MCP specification and its changelog.